**If I block claude.com and code.claude.com, will my self-hosted Claude Code sessions stop working?**

No, blocking them only affects documentation lookups. In a Claude Code self-hosted environment, which runs cloud sessions on runners you deploy in your own network and is in public beta on Team and Enterprise plans, `code.claude.com` and `claude.com` are reached on port 443 during sessions. They serve documentation lookups by the built-in claude-code-guide agent and pre-approved WebFetch requests.

One separate flow also uses `claude.com`: interactive `claude auth login` signs in through it. That is a host-side step, so run it from a host whose egress allows it instead of opening session containers.